An operations manager at a podcast studio keeps an inventory of every tool that the team's software connections expose. She has logged the editing features of a new video connector and now needs the housekeeping ones, those dealing with projects, files, jobs and links.

For AI Producer by OpusClip, a video-editing connector in the Claude marketplace, the listing supplies them. The project tools are `list_projects`, `get_project`, `list_project_assets`, `get_project_asset`, `list_versions` and `finish_project`. The workspace tools are `list_workspace`, `get_workspace_file` and `commit_workspace`. Two tools concern tasks: `get_task` and `cancel_task`.

Four more go at the end of her inventory: `get_view_url`, `get_export_url`, `get_pricing` and `get_chat_history`. That makes fifteen entries for this part of her sheet. She records the names exactly as the AI Producer by OpusClip listing spells them, in lowercase with underscores.